**`drop_block` and `error` defined**

`drop_block` is the outcome of a failed preserved-thinking check in which the reasoning after the edit point is lost. `error` is the outcome in which the request itself fails. Both follow the same finding by the Claude API: the `system` prompt, `tools` or earlier messages no longer match what a replayed `thinking` block's `signature` recorded. They concern models with preserved thinking, a group that includes Claude Fable 5.2, Claude Mythos 5.1, Sonnet 5.5+ and Claude Haiku 5.5.